An engineer at a parcel delivery company uses the Claude API to clean up messy addresses. He timed 40 sample tasks before and after a change and wants to announce that the worst waits have improved. The figure he has in mind is p99 latency, the slowest 1 in 100 requests, and 40 tasks can't support that claim. Measuring p99 reliably needs many tasks, and a p99 computed from a few dozen is only a hint.

If he selects "Slowest, p99" in the `/claude-api latency-optimize` workflow, it uses his choice and says plainly what the data can and can't show. A firmer number requires timing many more tasks, with the current setup and the change compared in the same run, on the same tasks, from the same client. Those runs spend API money, so the workflow gets his approval first.